Ben tidied up his university department's list of Claude usage analyses, hiding the old ones. A week later one of them is back, and he wonders whether he missed it or someone brought it back.

The Compliance API settles the question. The analyses are Smart Reports, and archiving one hides it from the organization's default report list. Restoring an archived report to that list produces a `claude_insights_report_unarchived` activity with the report's `report_id`, such as "insr_01HX...". An organization admin can perform the restore. The delegate who ran the report can too, a delegate being a member the organization allowed to run reports on a limited scope.

```
GET /v1/compliance/activities?activity_types[]=claude_insights_report_archived&activity_types[]=claude_insights_report_unarchived
```

Requesting both types lets Ben see his archive action and any later restore for the same `report_id`. The `actor` field shows who made each change.